When the Claude Code display turns garbled or partly blank, a full terminal redraw repairs it without discarding your input or conversation history; press `Ctrl+L` to trigger one. To step out to your shell and come back later, suspend the process with `Ctrl+Z`, a shortcut limited to Unix. Running `fg` from the shell brings Claude Code back.